**Decision guide: checking the Zoho Books plugin against a task**

Three questions help in deciding whether to use the Zoho Books plugin from the Claude marketplace for work on contacts, items, users, taxes or customer payments.

**1. Is the developer trusted?** The marketplace listing for the plugin says to use plugins only from developers you trust. It explains that the tools a developer makes available are outside Anthropic's control, and that Anthropic is unable to verify that they will work as intended or stay unchanged. If the answer is no, the listing's advice is not to use the plugin.

**2. Does a tool exist for the record in question?** Tools are the plugin's named operations, and these five record types have the following:

- Contacts: `get_contact`, `list_contacts`, `delete_contact`
- Items: `get_item`, `create_item`, `delete_item`
- Users: `get_user`, `list_users`
- Taxes: `list_taxes`, `update_tax`
- Customer payments: `get_customer_payment`, `delete_customer_payment`

**3. Does the verb match the task?** The first word of each name is its verb, and no record type above has every verb. Items are the only one of the five with a create tool, and taxes are the only one with an update tool. User tools are confined to get and list. Delete tools are listed for three of the five: contacts, items and customer payments. A task that calls for a new contact finds no create tool for contacts in the listing, whereas a task that calls for a new item matches `create_item`.